**Reference card: context-management types in the Anthropic Go SDK (beta)**

These entries cover the Go types that configure context edits on a Claude API request. A union, in this SDK, is a struct whose variant is selected by setting one `Of...` field.

**`BetaContextManagementConfigEditUnionParam`.** The element type of the `ContextManagement.Edits` slice. An entry names its edit by assigning a pointer to an `Of...` field: `OfCompact20260112` selects compaction, and `OfClearToolUses20250919` selects the clearing of old tool results.

**Betas by edit type.** No single beta covers all three edits.

| Edit type | Required beta |
|---|---|
| `BetaCompact20260112EditParam` | `compact-2026-01-12` |
| `BetaClearToolUses20250919EditParam` | `context-management-2025-06-27` |
| `BetaClearThinking20251015EditParam` | `context-management-2025-06-27` |

The two clearing edits are enabled with `Betas: []anthropic.AnthropicBeta{"context-management-2025-06-27"}`. The compaction beta does not enable them.

**`BetaClearToolUses20250919EditParam`.** The edit that clears old tool results. Its beta is available as the constant `anthropic.AnthropicBetaContextManagement2025_06_27`, and it is configured with three fields: `Trigger`, `Keep` and `ClearAtLeast`.

**`Trigger`.** A union. An input-token trigger goes inside the wrapper type:

```go
Trigger: anthropic.BetaClearToolUses20250919EditTriggerUnionParam{
    OfInputTokens: &anthropic.BetaInputTokensTriggerParam{Value: 30000},
},
```

**`Keep` and `ClearAtLeast`.** Plain structs, assigned directly, with no wrapper and no `Of...` field:

```go
Keep:         anthropic.BetaToolUsesKeepParam{Value: 3},
ClearAtLeast: anthropic.BetaInputTokensClearAtLeastParam{Value: 5000},
```